**Can a `fallbacks` value on one request override the middleware's model list?**

*I figured per-request settings win over client settings.*

Not here. Client-side fallback is the beta SDK middleware that retries refused Claude Messages API requests on the models you list. A request that sets `fallbacks` conflicts with it and raises an error instead of overriding it. Send such requests from a client that has no middleware. In the Python SDK, that means keeping two clients:

```python
from anthropic import Anthropic, BetaRefusalFallbackMiddleware

retrying_client = Anthropic(
    middleware=[BetaRefusalFallbackMiddleware([{"model": "claude-opus-4-8"}])],
)
plain_client = Anthropic()
```

Use `plain_client` for any request that sets `fallbacks`, and leave `fallbacks` unset on everything sent through `retrying_client`.